**Claude just finished building my skill. How do I test that it actually works?**

Open a new conversation and ask for the task the way you normally would, for example "draft this week's team update from these notes". Then make two checks.

First, look in Claude's thinking for "Reading [your skill's name]". If it isn't there, your request didn't match the skill's name or description, so adjust one of them or mention the skill by name, and try again.

Second, put the result beside the example you pasted into the skill and see whether the structure and register match. A Claude Skill starts saving you time once it has been tested like this.